An analyst who wants ready-made help with generating SQL, profiling tables, drafting dashboard specs or writing metric narratives can add the Data plugin in Claude Cowork, whose skills are built to read a data model and query against it. Some organizations have an admin who manages plugins, so this one may not be offered yet. In that case the analyst can skip it, because an ordinary Cowork prompt can answer an ad-hoc data question with no plugin installed.